An empty string or a `0` in a response from the Anthropic Go SDK is ambiguous: the Claude API may have sent that value, or the property may have been missing, `null`, or impossible to unmarshal, all of which leave the Go zero value in place. The way to tell these apart from real data is the `.Valid()` method on the per-property metadata stored under the struct's `JSON` field. It reports true only for a present, non-`null`, successfully decoded value. For an example struct with a `Name` string:

```go
if res.JSON.Name.Valid() {
	fmt.Println(res.Name)
}
```